A chief financial officer has to send board members a tidy view of what the company holds today, and later check what changed since the last snapshot. TRES Finance offers several exports that all seem to be about holdings.

According to the tres-report-advisor skill in the TRES Finance plugin for Claude Code, there are five balance reports. Asset Balances (`RAW_BALANCES`) shows current quantity, fiat value and cost basis. Asset Balances V2 (`RAW_BALANCES_V2`) shows current balances in a cleaner layout for sharing, which suits the board copy. Asset Balances + Time Capsule (`HISTORICAL_BALANCE`) reconstructs balances at a past date with no prior commit needed, while Asset Balances - Archives (`ARCHIVED_BALANCES`) reads a specific past commit snapshot. Balance Trends (`BALANCE_TRENDS`) compares current with previous balances to detect change, which answers the second question. The codes in parentheses are API types.